**What share of Claude API input tokens came from the cache?**

To measure how much of an organization's Claude API input was reused from the cache, sum three figures from the Admin Messages Usage API (`usage_report/messages`): `uncached_input_tokens`, the tokens under `cache_creation`, and `cache_read_input_tokens`. That sum is the denominator. Put the cache reads over it and multiply by 100, reporting 0 if there was no input at all. The Claude Cookbook calls this number cache efficiency. In its sample Python run, 267,751 uncached input tokens with no cache creation and no cache reads gave 0.0%.

```python
def cache_efficiency(uncached, creation, reads):
    total = uncached + creation + reads
    return (reads / total * 100) if total > 0 else 0
```